**Ruling out standard speed for a backup model, and the price of doing so**

To stop a fallback attempt from ever running at standard speed, give its entry `speed: "fast"`. The restriction holds in Claude API server-side fallback and in the SDK's client-side fallback alike. Before using it server-side, check two things about the named model. Lacking fast mode, it turns the entire request into a 400 error, not just that attempt. With a fast mode limit of 0, or one that has been reached, the response is the refusal from the earlier attempt.